Every message to a food-truck ordering bot should end in a ticket for the kitchen, so Imogen made tool calls mandatory. Later she gave Claude a reasoning budget to untangle complicated group orders, and requests began failing with a 400 `invalid_request_error`:

```text
Thinking may not be enabled when tool_choice forces tool use.
```

The budget comes from extended thinking, the deprecated Claude API setting controlled by `budget_tokens`. It can't be combined with forced tool use, which means a `tool_choice` of `any` or a `tool_choice` that names one tool. Imogen's first idea, swapping `any` for the name of her ticket tool, would hit the same error. The values that clear it are `auto` and `none`. Her bot still needs its ticket tool, so she sets `tool_choice` to `auto` and keeps thinking on.